A finance-tools developer, Adaeze, has a tool that returns several hundred line items per employee. She has been hand-writing a trimming layer so that the raw records don't flood Claude's context window, the text the model reads on each turn.

Programmatic Tool Calling (PTC) in the Claude API moves that trimming into code that Claude writes and runs in the code execution environment. The Claude Cookbook expense example of November 24, 2025, using `claude-sonnet-4-6`, showed context preservation as its primary benefit. Claude's code fetched hundreds of expense line items, parsed the JSON, filtered by status, summed amounts by category and compared the totals against budget limits. The raw expense data and its metadata never passed through the model's context window, and token usage dropped significantly. Adaeze's filtering and summing can happen the same way, in the code Claude writes.